A dog groomer is sketching ideas for a line of mugs aimed at poodle owners. Nothing is drawn in final form yet. Before spending time on the artwork, she wants some idea of what shoppers type into Etsy and how crowded the theme already is.

The Print on Demand Listings for Etsy plugin in the Claude marketplace has a skill for this planning stage, `find-pod-keywords`. It finds Etsy keywords and tags for a print on demand design or theme, and it gives estimated searches and competition with them. The search and competition figures are estimates. The skill is meant for when a seller plans a new T-shirt, mug or poster design, or looks for a print on demand niche. Because it accepts a theme as well as a design, the groomer can start from her poodle idea alone.